**I like keeping constructors thin, so I'd move the setup logic into a `resolve_*()` function. That fits the Anthropic Python SDK's style, doesn't it?**

Usually it doesn't. The CLAUDE.md contributor guide in anthropics/anthropic-sdk-python says that logic which only ever builds one object goes in that object's `__init__`, not in a separate `resolve_*()` function. Its stated reason is short: "Less indirection is the point."

The guide makes one exception. If something rebuilds instances elsewhere, the logic may live outside `__init__`. When nothing does and the logic serves a single object, it stays in the constructor.